**Briefing: What the Chatway Listing Claims About AI Tasks and Helpdesk Features**

Subject: "Omnichannel Customer Support - Chatway," a Claude marketplace plugin for managing customer support across multiple channels in Claude with Chatway.

The plugin's listing makes claims of three kinds, and it helps to keep them apart.

**AI tasks.** The listing says users can apply AI to four jobs. It can answer customer questions by drawing on the user's knowledge base, which is the business's store of support reference material. It can triage conversations, meaning sort them, and assign them. It can pass a conversation to a human agent. It can also analyze trends in support activity.

**Helpdesk components.** Separately, the listing describes what Chatway's customer service helpdesk includes. A helpdesk is the system a support team uses to manage customer requests. Four components are named: an AI chatbot that is built in, ticketing, automations and mobile apps. The listing attributes these features to Chatway's helpdesk product.

**Website compatibility.** On the question of where it can be used, the listing states that it works with Shopify, WordPress, Wix and any website. The three named platforms are therefore not presented as the limit of compatibility.

All three sets of statements come from the plugin's marketplace listing.